**Invesco for Advisors: a plugin in the Claude marketplace**

Invesco for Advisors is one of the plugins listed in the Claude marketplace. Its listing is at claude.com/marketplace/plugins/invesco-for-advisors and carries an "Add to Claude" link for adding the plugin to Claude. Under the name, the listing sums up the plugin in a single line: "Tools to help solve your investing and business challenges." The line names two kinds of challenge, those that concern investing and those that concern the advisor's business.

Invesco's description repeats that pairing. It invites advisors to connect with Invesco for "solutions and practice support," where practice means the advisory business that an advisor builds and runs. According to Invesco, this support can help advisors do three things:

1. simplify complexity,
2. strengthen client outcomes, and
3. grow what matters for their business.

These benefits are Invesco's own claims about its offering, and Invesco phrases them as things its solutions and support "can help" with.

The listing also names the tools that come with the plugin. There are three of them:

- `get_model_positions`
- `get_models`
- `get_referral_script`

All three names start with the prefix `get_` and are written in lowercase with underscores between the words. Two of them contain the word "model," once in the singular (`get_model_positions`) and once in the plural (`get_models`). The third, `get_referral_script`, is the only name that does not.